**Q: How much is code in the Anthropic Python SDK allowed to second-guess a request before sending it? I'm wondering what reviewers push back on.**

The REVIEW.md file in anthropics/anthropic-sdk-python marks three patterns in this area as Important findings.

First, a client-side copy of validation that the API does: if the API already validates something, the SDK should not repeat that validation. Second, code that validates, reorders, defaults or drops part of a request the caller built. All four actions count, so filling in a default or removing a field is reported just as rejecting a value is. Third, code that fails on an enum member, union variant or field that the current SDK version does not know.